**Sonnet 5 pricing in the `/model` picker**

Sonnet 5's pricing is shown in Claude Code's `/model` picker and in the bundled `claude-api` skill. Claude Code 2.1.243 updated both so that they present $2/$10 per Mtok (million tokens) as the standard list price of Sonnet 5 rather than as a limited-time promo.